**I've been trimming our CLAUDE.md by moving chunks of it into Claude Code rules, without setting any paths. That saves tokens, right?**

No, not by itself. In Claude Code, an unscoped rule, meaning one without `paths:`, works the same way as content placed in CLAUDE.md. Anthropic's June 18, 2026 article on steering Claude Code puts it this way: "An unscoped rule is mechanically identical to putting the content in CLAUDE.md: always loaded, always costing tokens." The saving comes from scoping. A rule scoped with `paths:` loads only when matching files are touched, so a rule that applies only to `src/api/**` stays out of context while Claude works elsewhere. Check which of your moved rules concern only part of the codebase and scope those.